The openshell-policy reference, found at `managed-agents/self-hosted-sandboxes/openshell-policy` in the anthropics/claude-quickstarts repository, runs Claude Managed Agents sessions with each session's tools inside an NVIDIA OpenShell sandbox. It sets four goals. A person decides the most access each kind of agent may ever have, called its ceiling. No sandbox runs a policy that OpenShell's prover has not proved inside that ceiling. Within the ceiling, a kind of agent starts with what its sessions were seen to use, worked out in staging and merged by a person. Every step is recorded.